The `system.message` event is how Claude Managed Agents accepts a system instruction in the middle of a session. Once sent, the instruction applies to that turn and to all later turns. It is the Managed Agents counterpart of appending a `role: "system"` message in the Messages API. The event matters because the agent's own `system` field cannot change during a session, so editing that field is not an option once the session is under way.